Exporting to HTML, PDF, Klaviyo, Mailchimp or HubSpot is covered by five tools available to Claude through one plugin:

```
migma_export_html
migma_export_pdf
migma_export_klaviyo
migma_export_mailchimp
migma_export_hubspot
```

Creating, cancelling and archiving campaigns correspond to `migma_create_campaign`, `migma_cancel_campaign` and `migma_archive_campaign`. Email editing has `migma_edit_email`, and adding to a knowledge base has `migma_add_knowledge_base`. All ten belong to Migma, the email marketing plugin on the Claude marketplace.